`/resume`, typed bare with nothing after it in Claude Code's agent view, began opening a picker of past sessions in v2.1.212. The picker listed sessions of the repository that agent view was opened from. Agent view is the research-preview screen for dispatching and managing background sessions, and it starts from the shell with this command:

```bash
claude agents
```